**Worked example: the firm reminder in the invoice-chase skill**

Anthropic's Small Business plugin, in the anthropics/knowledge-work-plugins GitHub repository, has a skill called invoice-chase. One of its reference examples, firm-reminder.md, shows a payment reminder email written for a made-up customer who pays late repeatedly.

*The scenario.* Smith LLC owes USD 450 on an invoice that is 47 days past due, and it paid late on 3 of its last 4 invoices. The example gives this customer the score `repeat-late` and sets the tone to Firm.

*The subject line.*

```
Past due notice: Invoice #1038 — USD 450 (47 days overdue)
```

The words "Past due notice" come first, followed by the invoice number, the amount owed and the number of days overdue.

*The opening.* After "Hi Tom," the body begins:

> Invoice #1038 for USD 450 is now 47 days past due. The original due date was March 11.

These two sentences carry four details: the amount, the invoice number, the days overdue and the original due date. The example's notes, headed "Why this works," credit this direct statement of the facts as one reason the email is effective.

*The request.*

> Please remit payment by May 2. You can pay online here: [Pay Invoice #1038 — USD 450]

May 2 is the only payment deadline in the body, and the bracketed link is the only payment link. The notes list both choices as strengths: "One clear deadline in the body" and "Single call to action — one payment link."